A meeting-notes product sends transcripts to Claude Haiku 5.5. Its cost spreadsheet uses one flat rate, which matches the bill for ordinary meetings but comes in far too low for all-day workshops.

Claude Haiku 5.5 has two price tiers, chosen by prompt length. MTok means one million tokens.

| Prompt length | Input | Output |
| :-- | :-- | :-- |
| Up to 100,000 tokens | $0.10 / MTok | $0.50 / MTok |
| Over 100,000 tokens | $0.50 / MTok | $2.50 / MTok |

Both rates are five times higher in the upper tier. The prompt's length also decides the output rate, so even a short summary is billed at $2.50 / MTok when its prompt exceeds 100,000 tokens.

The spreadsheet needs a branch at that threshold: prompts of 100,000 tokens or fewer use the first row, and longer workshop prompts use the second.